The "Cowork for Nonprofits" webinar from Anthropic teaches how to set up a job that Cowork can finish on its own. Anthropic names three parts of that setup: which files to give Cowork, how to describe the deliverable, and how to check its work. Cowork is Anthropic's term for Claude that a user hands work to and that sends back a finished output.